**We generate agent definitions from one shared template, and it always emits `configs` entries for web search and web fetch, toggled per project. Will that template survive Amazon Bedrock if both toggles are off?**

No. Web search and web fetch are not available in Claude Managed Agents on Amazon Bedrock (beta), and naming either one in the agent toolset's `configs` (`Configs` in C# and Go) returns a 400 error. An entry that turns the tool off triggers the error too, so the template has to omit both entries entirely for Bedrock.

If a project needs search, Amazon Bedrock AgentCore Gateway gives agents MCP tools, and these include AWS's Web Search Tool. AWS describes it on its "Add tools and skills" page.